A loop in a hotel chain's reporting job fires one usage request per credential and per workspace, then stitches the answers together. The concierge bot's mobile and kiosk versions each have their own key and workspace, and the developer wants them in one report.

The legacy usage endpoint for Claude Console organizations accepts several IDs in a single request. Repeat `api_key_ids[]` and `workspace_ids[]` once for each ID:

```bash
curl "https://api.anthropic.com/v1/organizations/usage_report/messages?\
starting_at=2025-01-01T00:00:00Z&\
ending_at=2025-01-08T00:00:00Z&\
api_key_ids[]=apikey_01Rj2N8SVvo6BePZj99NhmiT&\
api_key_ids[]=apikey_01ABC123DEF456GHI789JKL&\
workspace_ids[]=wrkspc_01JwQvzr7rXLA5AGx3HKfFUJ&\
workspace_ids[]=wrkspc_01XYZ789ABC123DEF456MNO&\
bucket_width=1d" \
  -H "anthropic-version: 2026-10-21" \
  -H "x-api-key: $ANTHROPIC_ADMIN_KEY"
```

The `apikey_...` values are the filter; the request itself authenticates with an Admin API key, since keys scoped to a single workspace don't work here. This endpoint is part of the legacy Usage and Cost API, and new integrations should use the Usage and Cost Analytics API (beta).